**Three questions before picking a model for a recipe app**

A developer building a meal-planning app wants it to suggest recipes from a list of pantry items. She has opened the Claude model lineup and can't tell where to begin.

Choosing a Claude model on Claude Platform means weighing three criteria:

- **Capabilities:** Which features and capabilities does the application need?
- **Speed:** How quickly must the model respond inside the application?
- **Cost:** What is the budget for both development and production usage?

For her app, she writes down what the suggestions must accomplish, how long a cook will wait on screen, and what she can spend. The cost answer has two parts: the requests she sends while building, and the traffic from real users after launch. With those answers written, she can compare Claude models against her own requirements.